**When an authorization server has no CIMD support**

An existing Model Context Protocol (MCP) client may meet an authorization server that lacks support for Client ID Metadata Documents (CIMD) but lets clients register at runtime at its `registration_endpoint`. In that situation the client has an option to try before prompting the user for a client ID and secret: Dynamic Client Registration (DCR). It is only a fallback for existing clients. Protocol version `2026-07-28` deprecated DCR, so anyone writing a new implementation should build on CIMD.